A veteran tour guide agrees to vet the sample questions for a walking-tour chatbot. The developer sends a page with the first line of each question and no instructions, and the guide replies, "The one about the bridge seems off." Four questions mention a bridge.

What the developer needs is an inputs review page, as Claude's eval-building workflow describes it: a hand-written page where a person checks the test inputs. It shows every input in full, each with its id and tags, so nothing is cut to a first line or sampled. It also prints the question the reviewer is answering, such as "Would a real visitor ask this?", and how to answer it: in chat, by case id. The guide can then name the exact bridge case. Long inputs are collapsed by default but remain complete.